Nothing to remove counts as an error when deleting a plugin installation setting in the Claude Enterprise Plugins API. Take a nightly job that deletes the `organization` setting on every organization-owned plugin in a marketplace: each plugin that already inherits the marketplace's default has no setting of its own, so the request for it fails. The job can skip plugins whose `organization_installation_preference_inherited` is already `true`, or it can expect the status that the API returns in this case, which is `404`.